The unified Claude experience brings Chat and Claude Cowork together on Enterprise plans. It makes Cowork available on the web, desktop, and mobile, and it does not need the "Cowork in the cloud" setting, which an Owner otherwise turns on for web and mobile access. The unified experience is not yet available to organizations with zero data retention, the HIPAA-ready configuration, or customer-managed encryption keys.